**FSIG and the MCP Antitrust Policy**

The Financial Services Interest Group (FSIG) in the Model Context Protocol (MCP) community treats competitively sensitive or non-public business information as out of scope, in line with the MCP Antitrust Policy. The categories its charter names are pricing, costs, margins, customer lists, market segmentation and competitive strategy. The Antitrust Policy also applies to FSIG's meetings, which are open to all.